**How to Prepare and Load a Batch with the corporate-legal ai-tool-handoff Skill**

The ai-tool-handoff skill, part of the corporate-legal plugin in Anthropic's claude-for-legal repository, moves bulk clause extraction to a tool such as Luminance or Kira in four steps: prepare the batch, load it (or instruct the loader), QA the output, and apply a judgment layer. This guide covers the setup and the first two steps.

**Settle the matter context.** Claude checks `## Matter workspaces` in the practice-level CLAUDE.md. When it is disabled, the default for in-house users, practice-level context applies. When it is enabled with no active matter, Claude asks the user to run `/corporate-legal:matter-workspace switch <slug>` or say `practice-level`. It loads the active matter's `matter.md`, writes outputs to that matter's folder, and never reads another matter's files unless `Cross-matter context` is `on`.

**Prepare the batch.** Identify the documents from the VDR (virtual data room) inventory, take the extraction targets from the practice CLAUDE.md, and note the materiality threshold so that the tool's output can be filtered.

**Load.** The same file says who loads. If that is Claude, it generates load instructions. Otherwise it writes this request for the loader:

```markdown
## [Tool] Load Request — [Deal code] — [Category]

**Documents:** [N] docs from VDR folder [path]
**Load to:** [Tool workspace/matter]
**Extraction targets:**
- Change of control / assignment
- Exclusivity
- [etc. per `~/.claude/plugins/config/claude-for-legal/corporate-legal/CLAUDE.md`]

**Filter output:** Flag only where extraction target is present — no need for "no CoC clause found" for every doc.

**Return by:** [date]
```

In the template, "CoC" is short for change of control.